At 2.25rem, the biggest text size allowed on a page from Anthropic's Small Business plugin is kept for a dashboard's single headline number and should appear sparingly; its token is `--text-3xl`. Six smaller sizes sit beneath it: 1.75rem (`--text-2xl`), 1.375rem (`--text-xl`), 1.125rem (`--text-lg`), 1rem (`--text-base`), 0.875rem (`--text-sm`) and 0.75rem (`--text-xs`). Skills producing HTML artifacts pick from these values and do not introduce others. Together they form the seven-step type scale set out in the plugin's `small-business/shared/artifact-style.md`.